**Do I need to parse SSE lines by hand to stream from Claude in PHP?**

No. The Anthropic PHP SDK supports Server-Sent Events (SSE) streaming through its own method, `$client->messages->createStream(...)`. You loop over the returned stream with `foreach`, and `$event->type` tells you what kind of event each one is.

```php
$client = new Client();

$stream = $client->messages->createStream(
    maxTokens: 1024,
    messages: [['role' => 'user', 'content' => 'Hello, Claude']],
    model: Model::CLAUDE_OPUS_5_6,
);

foreach ($stream as $event) {
    echo $event->type . PHP_EOL;
}
```

One condition applies: the HTTP client has to return the response body incrementally. The SDK configures Guzzle for that when Guzzle is the discovered PSR-18 client, while a buffering client yields all events together once the response completes.